**Pull request description: configure the Python Foundry client with a full base URL**

*Summary.* Our service calls Claude Opus 5.6 in Microsoft Foundry through the Anthropic Python SDK. Our config store keeps full URLs, so this change moves the client from a resource name to a base URL.

*Before:*

```python
client = AnthropicFoundry(
    api_key=os.environ.get("ANTHROPIC_FOUNDRY_API_KEY"),
    resource="example-resource",
)
```

*After:*

```python
import os
from anthropic import AnthropicFoundry

client = AnthropicFoundry(
    api_key=os.environ.get("ANTHROPIC_FOUNDRY_API_KEY"),
    base_url="https://example-resource.services.ai.azure.com/anthropic/",
)

message = client.messages.create(
    model="claude-opus-5-6",
    max_tokens=1024,
    messages=[{"role": "user", "content": "Hello!"}],
)
print(message.content)
```

*Notes for reviewers.*

1. `resource` is removed rather than kept beside `base_url`, because the two parameters are mutually exclusive. The destination is unchanged: the SDK expands a resource name to `https://{resource}.services.ai.azure.com/anthropic/`, which is the URL now written in full. `example-resource` stands in for our real resource name.
2. The matching environment variables are `ANTHROPIC_FOUNDRY_RESOURCE` and `ANTHROPIC_FOUNDRY_BASE_URL`. The second can stand in for the resource name in every SDK except C#, so our C# worker stays on the resource name.
3. The request itself is untouched, and the reply is still read from `message.content`. `model` remains `claude-opus-5-6` because our deployment kept the model ID as its name. A custom deployment name would go there instead.
4. No key appears in this diff. The key, copied from the **Key** field on the deployment's **Details** tab, lets anyone who has it call Claude through our Foundry resource, so it must stay out of version control and must not be shared publicly.
5. Our plain HTTP test script sends the same key in `x-api-key`. It needs no edit, since Foundry takes the key in that header or in `api-key`.